**Gate 3 for rfq-to-quote lines that have no model**

Gate 3 of the Claude for Manufacturing `rfq-to-quote` skill applies even to a quote line for which no estimating model was built. A repeat part, or any line with a current-revision routing, stops there too. In place of a model, the estimator is shown the operation list the line would be priced from and the tolerance reading. Nothing is priced until the estimator says yes. Such a line has no geometry estimate to hold the approval, so the yes goes in the intake form's `gates_passed`.